The `initial_events` array, which seeds a Claude Managed Agents session with events at creation, has specific rejection cases. The API returns 400 when the list contains more than one `user.define_outcome` event, when a `user.define_outcome` has no `rubric`, or when file-sourced `document` content blocks number more than 100 across the whole list. A request body larger than 32 MB returns 413 instead.